Many different people use the coaching app that Omar develops for a chain of gyms, and he wants each request to Claude tied to the person it was made for. So far he has tracked this in a separate log of his own. His project depends on ClaudeForFoundationModels 0.1.4.

The package has a feature aimed at this goal. Version 0.2.0 of ClaudeForFoundationModels, from the anthropics/ClaudeForFoundationModels repository, was released on 2026-09-09 and added the ability to attribute requests to a user profile. Omar's version predates that addition, so he has to upgrade to 0.2.0 to get it. The move crosses a breaking change, since 0.2.0 also adopted Xcode 27 beta 5 and began replaying assistant turns, meaning the model's earlier replies, as the API sent them.